Before committing the whole company, an admin at an engineering consultancy wants a small trial of Claude in finance and sales. This is Phase 1 (Pilot) in Claude Academy's rollout playbook, meant to validate the configuration and produce first proof points.

She recruits 1–2 champions (enthusiastic adopters who drive peer adoption) per pilot department. She enables initial connectors, which link Claude to team tools, org-wide, and sequences security review by risk tier; read-only first is common. She sets the pilot group's initial governance posture, the stance on skill and plugin sharing. She defines 2–3 success metrics upfront with feedback loops such as a pulse survey, then announces the launch, connectors and enablement opportunities to the pilot group.

Champions install and try Anthropic's pre-built function plugins for their department, build 2–3 starter skills for their own work, and report in the champions channel what is working or blocked.